**Q: Too many alerts in Resolve. Can Claude help?**

The LogMeIn Resolve connector for Claude lists cutting alert noise as one of its uses. According to its listing in the Claude marketplace, a technician can review which alerts are firing, spot the pattern among them, and then acknowledge alerts in bulk. The connector's tools include one named `acknowledge_alerts`. The work happens in the Claude conversation, where you ask about your Resolve environment in plain language and act on the answer. The connector needs a LogMeIn Resolve account and operates within your existing Resolve permissions, and the listing says that read actions never change data while updates are yours to approve.